**The zoom tool cell is self-contained**

The Claude Cookbook zoom tool keeps its schema and implementation in one Python notebook cell that depends on no other cells, so it can be copied directly into another project. Its only outside requirements are Pillow and the anthropic SDK, the latter for type annotations. The cell's imports are:

```python
import base64
import math
from io import BytesIO
from anthropic.types import ImageBlockParam, TextBlockParam, ToolParam
from PIL import Image as PILImage
```